# Decision guide: picking a provider for the Claude Code base action

The Claude Code base action, found under `base-action` in anthropics/claude-code-action, is a GitHub Action that lets GitHub workflows run Claude Code. Its design is provider-agnostic, which means it is not tied to one service: it supports the Anthropic API, AWS Bedrock and Google Vertex AI. The choice among the three decides how the action authenticates.

**If the workflow should use the Anthropic API,** it is using the default provider. The requirement is an API key, which the workflow passes through the `anthropic_api_key` input.

**If the workflow should use AWS Bedrock,** set this input:

```yaml
use_bedrock: true
```

With that setting, the action uses OIDC (OpenID Connect) authentication.

**If the workflow should use Google Vertex AI,** set the matching input:

```yaml
use_vertex: true
```

Authentication is again through OIDC.

| Provider | Default | Input | Authentication |
|---|---|---|---|
| Anthropic API | Yes | `anthropic_api_key` | API key |
| AWS Bedrock | No | `use_bedrock: true` | OIDC |
| Google Vertex AI | No | `use_vertex: true` | OIDC |

Provider choice is a separate question from trust. The base action's README warns that the action does not enforce any trust boundaries on its own and that the caller is responsible for ensuring the working directory and prompt are trusted. For workflows that process untrusted input, such as issues, fork pull requests or external comments, the README directs users to `anthropics/claude-code-action` instead.